**Q: I'd like a per-person usage report for our Claude Tag channels. Can I group the OpenTelemetry data by the user attributes to see who asked Claude for what?**

Don't rely on that. In Claude Tag channel sessions, Claude works as your organization's shared identity, so the `user.*` attributes in Claude Code telemetry, such as `user.account_uuid` and `user.account_id`, might not identify the person who tagged Claude. What you can separate is the sessions themselves. Group on `ccr.session.id` to tell cloud sessions apart, and set `OTEL_METRICS_INCLUDE_ENTRYPOINT=true` so that metrics and events carry `app.entrypoint`, which equals `claude-in-slack` for Claude Tag sessions.